`"max_tokens"`, `"model_context_window_exceeded"` and `"tool_use"` are `stop_reason` values that a Claude API on-demand compaction request (beta `compact-2026-09-04`) can return with no summary, and each has its own resend fix. The first means the summary was cut off, so raise `max_tokens`. The second means the summarization prompt had no room, so shorten `instructions` or send fewer messages. The third means the model called a tool instead of writing the summary, so resend with `instructions` that tell it not to call tools.